No external bash loop is required to make Claude Code repeat a task until it is complete. The repetition can take place within the session that is already open: the user enters `/ralph-loop` a single time, Claude Code works on the task, and each attempt to exit is blocked and answered with the same prompt as before. The component that intercepts those exits is a Stop hook, stored in `hooks/stop-hook.sh`, and it is the mechanism behind Anthropic's Ralph Loop plugin.